To convert 3D CAD and mesh files, the 3D CAD Converter plugin for Claude relies on a command-line tool called `cadconvert`, which is the CLI (command-line interface) of 3D CAD Converter. The plugin's marketplace listing assigns this conversion work, done through `cadconvert`, to the component named contenta-cad, which ships alongside a second component called Cad Converter.